**Does having Claude browse cost more usage than chatting? Would switching to the other browser avoid that?**

Yes to the first question, and no to the second. Web tasks consume more usage than regular chats, and that holds for both of the browsers that a Claude Team or Enterprise organization can turn on: the built-in browser in the side panel of the Claude desktop app, and the Claude in Chrome extension. Whichever one your users pick, expect a task in which Claude works on websites to use more than an ordinary chat does. Moving from one browser to the other doesn't bring web tasks down to the level of a regular chat.